Tool definitions add cost to a run when they are loaded, even if the agent never calls them and prompt caching is on. Anthropic measured this on a 20-issue triage job with Claude Sonnet 5, adding real definitions from public MCP servers to the agent's own two tools. With every definition loaded, a run cost $0.55 at 7 tools and $1.02 at 502 tools, nearly double. Each figure is the mean of three runs at list prices.